# Review: pilot plan for a Claude Code self-hosted environment

**Plan as submitted**

> Plan tier: Team
> Sessions: developer sessions on github.com repositories, plus Claude Tag sessions
> Runner: Linux container, Claude Code v2.1.224, no Python
> Outbound HTTPS: `api.anthropic.com` only
> GitHub: connector enabled by an Owner, no further action

**Comment 1, plan tier: fine.** A self-hosted environment runs Claude Code cloud sessions on infrastructure that we operate, and runner processes that we deploy execute them. Team and Enterprise plans both have it. Please record that it is in public beta.

**Comment 2, runner image: change required.** Version 2.1.224 is too old for this workload. Serving Claude Tag sessions takes Claude Code v2.1.229 or later. The image also needs `python3` on the runner's `PATH`, since the control plane supplies hooks for those sessions that run `python3`.

**Comment 3, network: change required.** One destination isn't enough. The clone needs outbound HTTPS to our git host. The install step needs `claude.ai` and the download hosts that it redirects to. Keep `api.anthropic.com` on the list.

**Comment 4, time: missing.** The plan says nothing about the clock. The runner host must be synchronized to real time, for example with NTP.

**Comment 5, GitHub: half done.** An Owner turning on the GitHub connector at https://claude.ai/admin-settings/connectors is one of two requirements. Every developer also needs a GitHub connection of their own before they can pick github.com repositories at session start.

**Revised lines**

> Runner: Linux container, Claude Code v2.1.229 or later, `python3` on `PATH`, clock synchronized
> Outbound HTTPS: `api.anthropic.com`, `claude.ai` and its download hosts, git host
> GitHub: connector on, each developer connected